**Q: I'd love to warn people before their login runs out. Does the TypeScript Agent SDK expose an expiry date, and can I trust it to the day?**

It exposes one, but it is only an expected date. `credential_expires_at` on `SDKResultMessage` is an ISO 8601 timestamp for when the stored claude.ai login or the Enterprise Admin Console sign-in should end, whichever comes first. The login can end as much as three days ahead of its date, so allow for that margin in a warning.

Expect the field to be missing for other kinds of credentials, and whenever no date is known. It needs Agent SDK v0.3.318 or later, and the Admin Console sign-in needs v0.3.347 or later.